**Detecting that Claude's script is waiting on your client**

A client using programmatic tool calling on the Claude API has to decide, for each response, whether a script in the code execution container needs a tool result. The feature requires code execution version `code_execution_20260120` or newer. The script is waiting when the response stopped for tool use and at least one tool call originates from code execution:

```json
"caller": { "type": "code_execution_20260120", "tool_id": "srvtoolu_abc123" }
```

A traditional call shows `"caller": { "type": "direct" }` instead. The two fields to inspect are therefore `stop_reason`, which must equal `"tool_use"`, and the `caller` of every `tool_use` block.